Code Review in Claude Code reads only the root `REVIEW.md`, taken from the default branch, when the default branch isn't protected and the pull request's base branch has neither a classic branch protection rule nor a ruleset. Included files and subdirectory `REVIEW.md` files are not read in this setup. An `@` include line stays in the root file as plain text, or is left out if the pull request changes the file it names.